**Q: Inference hooks are real time, so I assumed they beat the Claude Compliance API on every count. Why would anyone want the slower one?**

Timing is only one axis; the other is how much data you get. Inference hooks act inline: your organization's AI security server is handed each governed prompt before inference and can deny it on the spot. The Compliance API gives up that immediacy, since it fetches records only after the fact, but what it returns is richer. Two examples are organization settings and full non-text files.

So neither feature replaces the other. A hook can stop a prompt, which the Compliance API cannot do. The Compliance API is where you go when you need the fuller record afterward, such as a complete non-text file or the settings of an organization.